Svetlana's employer, an industrial sensor maker, keeps firmware on its own GitHub Enterprise Server and web code on github.com. Her inventory script stores Claude Code access grants by installation number, and two unrelated grants have collapsed into one row because their numbers match.

The fix is a second field in the Compliance API activity that she already reads. GET `/v1/compliance/activities` returns `ccr_agent_proxy_profile_created` when an agent proxy profile, a named bundle of access policy, is created. Its `github_access` array has one entry per GitHub App installation, identified by `github_installation_id`.

The optional `ghe_configuration_id` in each entry identifies the GitHub host configuration that the installation belongs to. It distinguishes installations that share a numeric installation ID across github.com and GitHub Enterprise Server hosts. For github.com installations it is absent. Svetlana keys her rows on both fields together and accepts entries that lack `ghe_configuration_id`.